**Q: Which webhooks hit the Linear × Claude Managed Agents bridge, and what's in each?**

The bridge, which is the service that sits between Linear and Claude Managed Agents, receives two.

- Linear calls `/linear-webhook` when the agent is @mentioned or assigned an issue. That payload carries `agentSession.id`, `organizationId` and issue context.
- Anthropic calls `/managed-agents/webhook` when a session goes idle. That payload carries only the session ID.

Neither payload includes a callback URL, and neither includes the agent's output. The quickstart's setup guide describes both as signals with IDs.